**Several Write calls, one plan**

If an agent in plan mode (`permission_mode="plan"`) calls the Write tool more than once, the earliest qualifying call wins. Each captured string is tested for a valid `<plan>` XML block and then for length over the 500-character default fallback before the next string is examined, so a long untagged first call is returned ahead of a tagged second one. No qualifying string means `(None, None)`. This is how `extract_plan_from_write_tool` behaves in the Claude Cookbook's chief of staff notebook from September 2025, built on the Python Claude Agent SDK.

```python
def extract_plan_from_write_tool(
    write_contents: list[str], min_fallback_length: int = 500
) -> tuple[str | None, str | None]:
```